An internal help desk bot at a hotel chain pastes six long procedure manuals into every prompt, even though a typical question touches just one of them. The developer would like the model to know that each manual exists without reading all six up front.

Agent Skills on the Claude API work that way. A Skill is a folder of instructions, scripts and resources, and a Messages API request lists its Skills in the `container` parameter alongside the code execution tool. With a supported model such as `claude-opus-5-6`, the system prompt receives each listed Skill's metadata, meaning its name and description. The model loads a Skill's full instructions only when they are needed.

The developer can package each manual as a custom Skill, writing a `name` and `description` in its `SKILL.md` frontmatter that say what the manual covers, and then list all six in `container`.